**Which sampling knobs disappeared from the `anthropic` Python SDK in 1.x?**

*We share one settings dict across a few helpers and I'm unsure what to look for when leaving 0.x.*

Version 1.x removed three sampling parameters: `temperature`, `top_p` and `top_k`. They show up in two forms, so search for both:

```python
temperature=0.5              # keyword argument
params = {"top_k": 40}       # quoted dict key
```

A shared settings dict is the second form, and a search limited to `name=` would miss it. Searching for the bare names catches both.

Only occurrences that feed Anthropic SDK calls are affected. Trace where each value ends up: edit it if it reaches the SDK, and leave it if it goes somewhere else.